A shared customer-owned bucket in Enterprise Frontier Safeguards (EFS, in beta on Claude Platform) is one that another workspace already sends data to. It weakens the usual check after an attach, which is to confirm that new objects arrive. In such a bucket, new objects don't show that the newly attached workspace's change took effect. Ask your Anthropic account team before you send real traffic to the workspace you just attached.